**Once Asana is connected to Claude Code, do I have to learn special commands for making tasks and looking things up?**

No, you ask Claude Code in ordinary language. The README for the Asana plugin suggests starting with "list my Asana workspaces" or "show my assigned tasks." Its example for creating work is "Create an Asana task in the Backend project titled 'Fix login bug' assigned to me." For deadlines it offers "What are my Asana tasks due this week?" and for finding projects on a topic it offers "Search Asana for projects about onboarding." These requests depend on Asana's V2 MCP server being connected, which the `/mcp` command confirms.